Adding up raw savings estimates for several Claude API cost levers can produce a total larger than the bill itself, because two levers may count the same tokens. A reference document pasted into each prompt, for instance, saves money if cached or if deleted, but both savings cannot be collected. The fix is to size each lever as if it stood alone, order the list, and reduce every lower-ranked figure by what higher-ranked levers already claimed. Such overlapping ceilings are treated as mutually exclusive.